**`mcp_servers` rules at a glance**

The `mcp_servers` array declares the Model Context Protocol (MCP) servers that a Claude Managed Agents (beta) agent connects to. An agent can list up to 20 of them, and every entry needs all three fields below.

| Field | Rule |
| --- | --- |
| `type` | Must be `"url"` |
| `name` | 1–255 characters, unique within the agent |
| `url` | Endpoint of the remote MCP server, up to 2,048 characters |